**Calling Claude via bedrock-runtime. Where does the beta for progress updates go? Also, will this carry over if we add Foundry or Google Cloud?**

On Amazon Bedrock (bedrock-runtime), the beta goes in the request body: add `thinking-display-updates-2026-08-18` to the `anthropic_beta` array. Set `thinking.display` to `"updates"` as well, which fills in the short notes that supported models such as Claude Opus 5.5 write between tool calls.

The feature is offered on both of those other clouds. Progress updates are in beta on each of these platforms:

- Claude API
- Amazon Bedrock
- Amazon Bedrock (bedrock-runtime)
- Claude Platform on AWS
- Claude Models on Google Cloud (Anthropic managed)
- Claude Models on Google Cloud (Google managed)
- Microsoft Foundry

Send the beta with each request wherever you run.